Slicing a model for a 3D-printing service takes a few minutes, and the developer calls the slicer directly inside the loop that reads the agent's events. Meanwhile, quick material-price requests go unanswered. The same loop also pauses to read what the customer types.

With async tools in Claude Managed Agents (enabled at session creation), the agent keeps working while calls are open, so the loop has to keep reading the stream. Slow tools belong in the background. In Python, with `run` as the client's own function that executes the tool and sends its result:

```python
import threading

if event.type == "agent.custom_tool_use" and event.evaluated_permission == "allow":
    threading.Thread(target=run, args=(event,)).start()
```

A chat client also reads the user's input outside that loop and sends each message at once with `events.send`. Because calls can now run at the same time, anything that the tools share needs guarding.